A support ticket classifier sends the same 700-token instructions with every request. On Claude Haiku 4.5 they were too short to reuse between calls, so the developer considered padding them with filler text.

On Claude Sonnet 5.6, padding isn't needed. Prompt caching has a minimum cacheable prompt, a length below which a prompt can't be cached, and it's lower on the new model:

| Model | Minimum cacheable prompt |
| --- | --- |
| Claude Sonnet 5.6 | 512 tokens |
| Claude Sonnet 5, Sonnet 4.6, Sonnet 4.5, Sonnet 4 | 1,024 tokens |
| Claude Haiku 4.5 | 4,096 tokens |

Instructions that measure 700 tokens on Claude Sonnet 5.6 clear its 512-token threshold and can be cached as they are. After migrating from any of the older models listed, it's worth reviewing short prompts that were previously left uncached.